**Giving Claude Tag sessions extra tools, variables, or network access**

To change what Claude's sandbox contains in Slack, an Owner first defines the contents and then assigns them. The setup script, environment variables, and network access level are entered in a new organization-shared environment, added from **Cloud environments** in admin settings. Assignment happens elsewhere, at **Claude's access > Channels**, on the page of the channel or workspace, or on **Slack** to cover the entire organization. The control is on that page's **Advanced** tab, under **Sessions**, and is labeled **Environment**.